The beta name `efs-2026-10-01` and the version `2026-10-21` accompany example calls that rename External Storage through the Claude API's beta Update External Storage endpoint (`POST /v1/organizations/external_storage/{external_storage_id}`). The version string travels in the `anthropic-version` header, which is optional for this endpoint. The beta name travels in the `anthropic-beta` header, whose type is an array of beta names.